**Finding the Ruby release with thinking titles and Academy enrollments**

Developers who want thinking titles, a beta feature, or Academy enrollments in Ruby should look to the Anthropic Ruby SDK release of 2026-12-21, which introduced both. It also taught the SDK a new stop reason, `schema_enforcement_failed`, and two new Claude model identifiers, `claude-sonnet-5-6` and `claude-opus-5-6`. The version number of that release is 2.24.0.